**Q: I just rolled out Claude Desktop on third-party (3P) to my team and nobody sees a Browser pane. Did I break something?**

Probably not. The built-in browser in Claude Desktop 3P is off by default, so the **Browser** pane stays hidden until an admin enables it. Set `builtinBrowserEnabled` to `true` in your managed configuration. In the in-app configuration window, the setting is in the **Capabilities** section, under **Built-in browser**. The change takes effect only after Claude Desktop restarts, so have users relaunch the app.

One exception applies: if your organization manages the app from the Enterprise Admin Console, skip these steps and turn the browser on from the console instead.